**The root hash differs from last week's. How do I tell normal growth from someone rewriting history?**

A changed root hash alone doesn't tell you, since the hash commits to every entry and a new checkpoint is published whenever the log grows. The Access Transparency transparency log (beta) answers this with a consistency proof. Start from last week's checkpoint, the signed statement of origin, size and root hash that you saved, and verify the proof against the later one. Success shows that the later checkpoint is an append-only extension of the earlier one, with nothing between them removed or changed. The protection depends on you having kept that earlier checkpoint. It is your saved copy that establishes the history you already observed only grew.